# How to send a first message to Claude on Google Vertex AI from TypeScript or JavaScript

The Anthropic SDK for Google Vertex lets a TypeScript or JavaScript program call Claude through Google Vertex AI. These steps take a project from installation to a printed response.

**1. Install the package.**

```sh
npm install @anthropic-ai/vertex-sdk
```

**2. Set two environment variables.** A client that is constructed with no arguments reads `CLOUD_ML_REGION` and `ANTHROPIC_VERTEX_PROJECT_ID` from the environment. It also goes through the standard flow of `google-auth-library`, the authentication package that the SDK works with.

**3. Create the client and send a request.** The client class is `AnthropicVertex`, and a message goes out through `client.messages.create`. This request gives one user message to the model `claude-sonnet-5-6` and sets `max_tokens` to 300.

```js
import { AnthropicVertex } from '@anthropic-ai/vertex-sdk';

const client = new AnthropicVertex();

async function main() {
  const result = await client.messages.create({
    messages: [
      {
        role: 'user',
        content: 'Hey Claude!',
      },
    ],
    model: 'claude-sonnet-5-6',
    max_tokens: 300,
  });
  console.log(JSON.stringify(result, null, 2));
}

main();
```

**4. Change the import if the program runs on Deno.** Deno v1.28.0 or higher is supported, and there the package name carries an `npm:` prefix:

```js
import { AnthropicVertex } from "npm:@anthropic-ai/vertex-sdk";
```

**5. Learn the rest from the main SDK.** The Vertex package extends the main Anthropic TypeScript SDK, `@anthropic-ai/sdk`. The README of that main SDK is the place to find further details on usage once this first request works.